`created_at`, `updated_at`, `archived_at`, `metadata` and `display_name` are fields of the credential object returned by the Claude API's Update a Credential endpoint, a beta endpoint for vault credentials (`anthropic-beta: managed-agents-2026-04-01`). In a sample response, the first two hold timestamps, `archived_at` is `null`, and the last two repeat the values that the request sent. The relevant excerpt follows.

```json
{
  "archived_at": null,
  "created_at": "2026-03-15T10:00:00Z",
  "metadata": {
    "environment": "production"
  },
  "updated_at": "2026-03-15T10:00:00Z",
  "display_name": "Example credential"
}
```